**The status bar's permission mode labels**

The status bar in the Claude Code CLI displays the active permission mode, meaning the setting for which actions run without a prompt. Each mode has its own label:

| Mode | Label |
| :- | :- |
| `default` | `⏸ manual mode on` (gray) |
| `acceptEdits` | `⏵⏵ accept edits on` |
| `plan` | `⏸ plan mode on` |
| `auto` | `⏵⏵ auto mode on` |
| `dontAsk` | `⏵⏵ don't ask on` |
| `bypassPermissions` | `⏵⏵ bypass permissions on` |